**Q: I set `"effortLevel": "xhigh"` in `~/.claude/settings.json`, assuming it covers every model. With Opus 5.5 it seems to do nothing. What am I missing?**

The user settings file is the exception. In `~/.claude/settings.json`, Claude Code ignores `effortLevel` for Opus 5.5, Sonnet 5.5, Haiku 5.5, Fable 5.2, and newer models. For a default effort level that reaches every model, add the key to project settings (`.claude/settings.json`), local settings (`.claude/settings.local.json`), managed settings, or the settings you pass with the `--settings` flag:

```json
{
  "effortLevel": "xhigh"
}
```

A level saved for a particular model under `modelSettings` in that same file is used instead of `effortLevel`.